The night before a district meeting, a high school science department head still has no presentation. She has the outline for about twenty slides on next year's lab program, and what matters to her is how long she will wait for the whole thing to be built.

Claude for PowerPoint, which brings Claude into PowerPoint, was updated in a way that bears on that wait. According to the Claude changelog, it now builds several slides at once. Because more than one slide is in progress at the same time, the full deck comes back sooner. For her, the practical step is to ask Claude for PowerPoint for the complete deck from her outline and let it work on several of the slides together.